Marisol writes paid crochet patterns, and a customer has shown her what looks like one of her patterns being reproduced by someone using Claude. Her first idea was to post angry comments online and hope someone at the company noticed.

Anthropic has a formal route for this: a copyright infringement notice. A copyright owner who believes a Claude user is infringing their copyright can send Anthropic notice of the alleged infringement. Anthropic then takes appropriate action under the U.S. Digital Millennium Copyright Act (DMCA) or applicable local copyright laws, as well as the EU Digital Services Act.

For Marisol, the practical step is to write up the claim with the required information and submit it through the form linked in the Anthropic Privacy Center article on reporting copyright infringement, or mail it to Anthropic's Copyright Agent in San Francisco.